**Q: If my Claude Code background session is waiting on a `/loop` wakeup, can an update kill it? And what happens to sessions whose scheduled task no longer exists?**

Claude Code 2.1.290, released October 5, 2026, changed both cases. Background sessions waiting on a scheduled wakeup (`/loop`) began being left running through updates and low memory, because a restart or shutdown in those situations could silently lose the wakeup.

A background session whose scheduled task is gone gets different handling. The release made it move to Completed about 20 seconds later, and it can be updated or shut down when idle.